Deepgram's internal cohort analysis sorted the company's developers by how much they used Claude and tracked how often their code was later replaced. Code that stayed in the codebase was counted as durable. Regular and power Claude users produced durable code at roughly 4–10x the rate of developers who did not use Claude. The heaviest use also drove about 9x higher churn, and Deepgram responded by setting its test-coverage standards for Claude-generated code higher, not lower.